**Is there a way to make Claude respond quicker during an incident?**

*When an alert fires, our on-call thread in Slack is waiting on Claude's output. I've used fast mode in Claude Code. Anything similar here, and what's the catch?*

Claude Tag, on Team and Enterprise plans, has fast mode, and it's the same fast mode you know from Claude Code. It gives a Slack thread faster output. The catch is price: each token costs more. That makes it a fit when response time matters more than cost, and a thread working a live alert is exactly that kind of case. An Owner has to allow fast mode for your organization before you can use it, and replies speed up only on an Opus version that supports it.